Creating a task is the server's choice in the Tasks extension of the Model Context Protocol (MCP), so a client cannot know ahead of time whether a tool call will yield an asynchronous task handle or a final result. SEP-2663, created on 2026-04-27, states that a client which negotiated `io.modelcontextprotocol/tasks` MUST cope with either shape on every augmented request. A server, for its part, breaks no rule by never producing a task and answering each time with the ordinary shape, `CallToolResult`.